Agencies that inspect TLS traffic to the Claude for Government gateway need all of their inspecting appliances to show one identical certificate for the gateway's host, on each connection. If the inspection swaps certificates partway through a single Claude Code sign-in, that attempt fails, and the user has to retry once the appliances are consistent. Claude Code, an early access offering in Claude for Government, closes the failed attempt with `The gateway's TLS certificate changed during sign-in`.